Input text can be labeled as either a "query" or a "document" by passing an argument, and the name of that argument is `input_type`. One graded question covered it in the July 2, 2024 Claude Cookbook guide on retrieval augmented generation (RAG), a guide that pairs Claude with Voyage AI embeddings. In the recorded run, the judge, Claude 3.5 Sonnet, accepted the answer that Claude 3 Haiku gave about this argument's existence and purpose.